**If Claude ignores `name` on tool results, can I strip it from all my result messages in the OpenAI SDK?**

Only from one of the two roles. In Claude's OpenAI SDK compatibility layer, a `tool` role message has its `name` ignored, while string content, `text` parts and `tool_call_id` are fully supported. A `function` role message is different: `name` is required there, although its value is ignored, and string content is the fully supported form. In Python:

```python
{"role": "tool", "tool_call_id": call_id, "content": "18 degrees"}
{"role": "function", "name": "get_weather", "content": "18 degrees"}
```

Here `call_id` holds the identifier of the tool call you're answering. Keep `name` on every `function` message.